**When the answer is in the chart**

Noor analyzes annual reports for a regional investment club. Her script pulls the words out of each PDF and sends them to Claude, but the revenue trend she cares about appears only in a bar chart, and her text-only step throws the chart away.

Sending the PDF itself through the Claude API keeps that information in reach. Claude's PDF processing goes beyond simple text extraction: along with the text throughout the document, it can analyze images and charts embedded in the file. Noor base64-encodes the whole report in Python and passes it as a document content block, then asks about the chart in a text block.

```python
[
    {
        "type": "document",
        "source": {
            "type": "base64",
            "media_type": "application/pdf",
            "data": file_bytes,  # base64 string of the report
        },
    },
    {"type": "text", "text": "Describe the trend in the revenue chart"},
]
```